`server-side-fallback-2026-07-01` is the beta header for server-side fallback, the Claude Platform feature in which the API retries a refused request on a fallback model. The feature is in beta on two platforms: the Claude API and Claude Models on Google Cloud (Anthropic managed). Its supported models are claude-fable-5-2, claude-mythos-5-2, claude-fable-5-1, claude-mythos-5-1, claude-fable-5, claude-opus-5-6, claude-opus-5-5, claude-opus-5, claude-sonnet-5-6 and claude-sonnet-5-5.